**One Claude turn, three API requests because it paused twice. Who decides what that costs?**

The pricing rules of Resumable Messages do. Resumable Messages is the Claude Platform beta (header `resumption-2026-10-08`) that lets you pick a turn up again after its response pauses at `max_tokens` or the server timeout. A single turn can therefore span several requests, and the feature has dedicated pricing rules that define how those requests are billed.

Base your estimate on those rules. They matter because a resuming request is not a clean continuation on the wire: when streaming, it sends the unfinished block again from its start, marking output that the paused response already returned with `"replayed": true`.

The beta covers listed models only, such as `claude-fable-5-2`, `claude-opus-5-5` and `claude-sonnet-5`.